**What is `deploymentMode` in Claude Desktop, and can my bootstrap server send it?**

`deploymentMode` decides whether Claude Desktop runs only on your third-party setup, only signed in to Claude.ai, or as each person chooses at sign-in. It is an enum that takes `3p`, `1p` or `any` for those three cases.

Your bootstrap server cannot deliver it. Claude Desktop ignores the key in a bootstrap server's response, so set it in an MDM profile or the local configuration file. It is not available in the Admin Console.

Mind your versions as well: the key arrived in Claude Desktop 4.16336.0, and earlier versions do not read it.